**Q: As far as I remember, the Python Agent SDK has one field for a custom system prompt and a second field for appending to it. Which should I be using?**

That two-field setup belongs to releases before 0.1.0. Claude Agent SDK for Python 0.1.0 merged `custom_system_prompt` and `append_system_prompt` into a single field named `system_prompt`, to simplify configuration. The merge was a breaking change, so code that sets either old field needs updating when you move to 0.1.0 or later. Set `system_prompt` on `ClaudeAgentOptions`, the SDK's options type. The same release also stopped including the Claude Code system prompt by default; to use it, set `system_prompt={"type": "preset", "preset": "claude_code"}` explicitly.